`content[index].text` in the buffered `agent.message` is the text that a Claude Managed Agents preview (event deltas, beta) approximates. Concatenating the preview's deltas in arrival order, keyed by `(event_id, index)`, is guaranteed to give a prefix of it. The result is not necessarily the whole text, because deltas might be shed under load.